`shared/latency-optimization/measuring.md` comes into play in the claude-api skill at the point where something is going to be timed. It covers four topics: what to log, percentiles, comparing two versions of a Claude application, and the probe, a script that times one request shape without running the app. An agent in the `latency-optimize` workflow leaves it unread until a measurement is planned. A timing alone doesn't make a change a win: the project's eval must also show that quality held.